Amara coordinates several Claude Code sessions on one migration, and they message her main session constantly. She wants her current task finished before the replies begin, and she needs time to read a long held message before deciding on it.

Claude Code 2.1.361 (January 6, 2027) improved both situations. When many messages arrive from other sessions, Claude finishes its current task and lets scheduled tasks start before answering them. The prompt for a message held from another Claude session shows as much as fits, and Ctrl+O shows more. That prompt has a wait, `dialogExpiry`, which a key or click restarts.

When a held message is cut off, Amara presses Ctrl+O to see more, and she presses a key or clicks to restart the wait while reading.